A migration of an old codebase keeps Oksana's Claude Code session open for days, with small jobs handed off to helper agents one after another. On an earlier project, a long session eventually refused to start any more helpers. She wants to know whether she must plan restarts again.

She does not, if she runs Claude Code 2.1.224 or later. Those helpers are subagents, and earlier versions capped subagent spawns at 200 per session. Version 2.1.224 removed that cap, so long-running sessions no longer refuse new agents on reaching that count.

The removal covers only the per-session total. Concurrency and depth limits still apply, which means that the number of subagents running at once and the depth of their nesting remain bounded. Oksana can pass 200 spawns in one session while still working within those two limits.